Tabletop game sessions in a storytelling app run for hours, and a rarely used tool, such as a treasure generator, may first be needed late in the evening. The developer caches the prompt and fears that bringing in a tool halfway through would throw the cache away, so every tool is sent up front.

With the Claude API, that precaution isn't needed. A tool marked `defer_loading: true` stays out of the initial system prompt, and tool search can load it during the conversation without invalidating an existing cache entry. The treasure generator's definition gets:

```json
"defer_loading": true
```

Breakpoints go elsewhere, because a deferred tool can't carry `cache_control`. The developer places the marker on a non-deferred tool, such as the dice roller:

```json
"cache_control": { "type": "ephemeral" }
```